A spend cap, in Linked billing under the Claude Platform OAuth beta, is the customer's own control for stopping usage of your app at a chosen amount. It doesn't travel with the customer. If you move a linked customer from one of their Claude organizations to another by unlinking and linking again, the cap that the first organization had for your app is not carried over to the second.